**Q: How should a Next.js component load Zoom's UI Toolkit and clean up after itself?**

A: The Next.js/React pattern in the Zoom plugin's `ui-toolkit/web` skill is a `'use client'` component. Inside `useEffect` it dynamically imports the Zoom Video SDK UI Toolkit, stores the default export in a ref, and calls `joinSession` only if an `isMounted` flag is still true and the container exists:

```typescript
const uitoolkitModule = await import('@zoom/videosdk-zoom-ui-toolkit');
const uitoolkit = uitoolkitModule.default;
uitoolkitRef.current = uitoolkit;

if (!isMounted || !containerRef.current) return;
```

The effect's cleanup function clears the flag and closes the session inside a try/catch:

```typescript
return () => {
  isMounted = false;
  if (uitoolkitRef.current && containerRef.current) {
    try {
      uitoolkitRef.current.closeSession(containerRef.current);
    } catch (e) {}
  }
};
```